# Porting a manual browser toolset loop between Python and TypeScript

The beta browser toolset exists in both Anthropic's Python SDK and its TypeScript SDK. A loop that runs it without the SDK's tool runner has the same logic in each language, but several spellings differ. In the table, `browser` is an instance of `MyBrowser`, your driver subclass of `BetaAbstractBrowserToolset20260801`. `block` is an item of `response.content`, and `call` is a block selected as a browser call.

| Step | Python | TypeScript |
| --- | --- | --- |
| Declare the tool | `tools=[browser]` | `tools: [browser.toJSON()]` |
| Match the block type | `block.type == "tool_use"` | `block.type === "tool_use"` |
| Match the toolset | `block.toolset_name == browser.toolset_name` | `block.toolset_name === browser.toolsetName` |
| Run a call | `result = browser.tool_result(call)` | `const result = await browser.toolResult(call)` |
| Detect failure | `failed = bool(result.get("is_error"))` | `failed = result.is_error === true` |

A block counts as the toolset's call only when both match conditions hold.

Lifetime management differs in structure. Python uses a context manager, where `backend` is your automation wrapper and `url_policy` your navigation check:

```python
with MyBrowser(backend, url_policy=url_policy) as browser:
    ...
```

TypeScript closes the toolset explicitly:

```typescript
const browser = new MyBrowser(backend, { urlPolicy });
try {
  // loop
} finally {
  await browser.close();
}
```

Type names live in different places as well. Python code writes `from anthropic.types.beta import BetaMessageParam, BetaToolResultBlockParam`. TypeScript reaches its types through a namespace: `Anthropic.Beta.BetaMessageParam` for the message history, `Anthropic.Beta.BetaToolResultBlockParam` for the results array, and `Anthropic.Beta.BetaToolUseBlock` for the type guard that narrows filtered content blocks.

Fields on the content blocks, including `tool_use_id`, `toolset_name` and `is_error`, keep their snake_case names in both languages.